**Our users are accountants, and the agent's running commentary is full of file paths and function names. Can that be changed, or is it baked in?**

It can be changed from the prompt. Claude Sonnet 5 sends user-facing progress updates during long agentic runs, and when their length or contents don't suit your use case, the fix has two parts: describe explicitly what an update should look like, and provide examples. For your audience, that might be:

```text
Write each progress update as one plain sentence for an accountant, naming the ledger step completed.
Example: "March invoices are matched, and April is next."
```

Cover both dimensions in your description, how long an update runs and what it contains, since Claude Sonnet 5 follows instructions literally.